While showing Claude how she chases overdue accounts, a dental-supply distributor named Faith interrupts twice. The first time she says, "No, not that one — we skip anything under USD 50." The second time, asked about a long-standing customer, she says, "Hmm, depends." She wonders how a reusable version of the task could handle both.

According to the `build-agent` skill in Anthropic's Small Business plugin, the corrections an owner makes during a walkthrough usually mark the judgment points, and the wording shows how to treat each. A definite statement, like skipping anything under USD 50, is a rule, and rules belong to the fixed part of the new skill. A reply like "hmm, depends" signals an approval gate, a point where the skill stops and the owner decides. Faith's new skill would skip small balances as a rule and ask her about the cases she hesitated over.